A tracing override of `execute` has a side effect even if it only logs. In the beta browser toolset of Anthropic's Python and TypeScript SDKs, any such override makes the SDK count every member (browser operation) as implemented. Claude is then offered every member that's on by default. If the parent driver serves just three members, the traced subclass offers others that it can't serve. Disable those through `configs` before you use the subclass.